**Where a client learns an MCP server's capabilities and extensions**

Live protocol negotiation is how a Model Context Protocol (MCP) client finds out which capabilities and extensions a server supports. Those values are negotiated at runtime and may shift with the client, identity, configuration or deployment state, which makes them a poor fit for a static file. Until a future revision defines the relationship between static claims and runtime variants, they stay out of the MCP Server Card, whose initial format was set by SEP-2127, a Final proposal created on 2026-01-21.